**I put a domain in `allowed_domains` on my Claude Managed Agents `web_fetch` tool, so the agent can always fetch it, correct?**

Not always. Since October 20, 2026, the `web_fetch` tool in Claude Managed Agents also follows your organization's web fetch domain restrictions, which admins set on the **Capabilities** page of the Claude Console. A URL must pass two checks: the organization's list, and the `allowed_domains` or `blocked_domains` list on the agent's `web_fetch` tool. Allowing a domain on the agent does not override an organization-level block.

Redirects count too. If the allowed URL redirects somewhere else, the URL it reaches must pass both lists as well. When a fetch you expected doesn't go through, check the Console settings and the redirect target.